# Anatomy of a Claude plugin

A Claude plugin is a folder. It bundles skills, MCP connectors, commands, and agents in whatever combination the author chooses, so that a person adds all of them in one step instead of one at a time. The folder holds a manifest, a JSON file that identifies the plugin to every Claude app and to Anthropic's directory, and the component directories sit beside it.

One placement rule governs the layout. The `.claude-plugin/` folder contains the manifest, `plugin.json`, and nothing else. Every other file or directory belongs at the top level of the plugin. A plugin named `expense-reports` could therefore contain these paths:

```
expense-reports/.claude-plugin/plugin.json
expense-reports/skills/file-expense/SKILL.md
expense-reports/commands/summarize.md
expense-reports/.mcp.json
```

Anthropic's directory accepts a plugin only when the manifest is at `.claude-plugin/plugin.json`.

Six manifest fields are read by every app and by the directory: `name`, `displayName`, `version`, `description`, `author`, and `license`. The `author` value is an object with its own `name` and `url`.

```json
{
  "name": "expense-reports",
  "displayName": "Expense Reports",
  "version": "1.0.0",
  "description": "File, track, and approve expense reports from a conversation, using your finance system's connector and your company's approval rules.",
  "author": { "name": "Example Corp", "url": "https://example.com" },
  "license": "MIT"
}
```

The apps do not all load the same components. Chat, Cowork, and Claude Code each load skills, commands, and a remote MCP server entry, although they handle them differently. Other components, such as agents and hooks, are loaded by only some apps. Claude Code supports more component types than chat or Cowork, so a plugin can contain pieces that only Claude Code uses.